`projectCoordinatorEnabled` is the configuration key that turns on project chats in Claude Desktop on third-party (3P). When an administrator sets it to `true` in the configuration source that applies on the device, every project gains a project chat, where Claude starts a thread for each piece of work and reads what those threads write. The key stays off until someone sets it. It takes effect only in Claude Desktop 18.57950.1 or later, and only where tasks run on the device.